Translate Listings for Etsy is a plugin in the Claude marketplace for Etsy sellers who want to reach buyers abroad. It takes a listing's title, description and 13 tags and shows them side by side in German, French, Spanish and other languages. A seller can use it on one listing or on many. Buyer messages are covered as well, since the plugin translates those too. According to its marketplace listing, the seller approves what goes to the shop.